**Q: I thought Claude Code always asks before editing or running anything. I opened a new terminal session and it just got on with the work. What happened?**

Your session started in auto mode, which is the default for new terminal and VS Code sessions. In auto mode Claude works without routine prompts, and a classifier checks actions such as shell commands and network requests.

The behavior you expected belongs to manual mode, where Claude asks before most actions that edit files, run commands or reach the network. Shift+Tab cycles the permission mode within a session.

Both modes are part of permissions, the rules that govern which actions Claude can take without asking. You can adjust those rules per project with `/permissions` or in settings.